**We have an ordinary Android phone app and my team lead wants it on Horizon OS. I've never touched VR before. Does the Meta VR plugin for Claude have anything for that situation?**

It does. The Meta VR plugin in the Claude marketplace includes a skill named `hz-android-2d-porting`, which guides porting existing Android 2D apps to Meta VR and Horizon OS. According to the plugin's listing, the skill covers three areas: input adaptation, panel layout and design requirements. The listing says to use it when adapting a mobile Android app for Meta VR, which matches the case of bringing a phone app over.